**Can I reuse my Claude Haiku 4.5 token budgets on Claude Haiku 5.5?**

*We have a spreadsheet of token counts and costs from Haiku 4.5. Is it still valid?*

No, measure again. Claude Haiku 5.5 has a different tokenizer from Claude Haiku 4.5, with three practical effects. The `usage` fields in responses and the results of token counting are higher for identical text. A fixed number of tokens fits less text. A `max_tokens` value tuned on Claude Haiku 4.5 might truncate equivalent output.

Count your prompts again with `model` set to `claude-haiku-5-5`. Then rebuild the cost estimates from those new counts and from Claude Haiku 5.5's own prices, remembering that the model has higher prices for long prompts.